**One unmet rule, two status codes**

A 400 from the Claude API and a 403 from Claude Models on Google Cloud (Google managed) can share a cause when the model is Claude Opus 5.6. The Google Cloud error lasts until data sharing is turned on. Both come from the 30-day data retention requirement, which didn't exist for Claude Opus 5.5 and which exempts organizations eligible for zero data retention (ZDR) with Claude Opus 5.6. Checking ahead of the switch whether retention must be enabled matters for Legacy ZDR customers and for cloud platform users.